**Fixing wrong answers from `/eval-builder classifier`**

`/eval-builder classifier` shows which past pull requests a custom Claude Approvals classifier answered incorrectly. To correct one, edit the classifier's files in your working tree and run the eval again from the Claude Code prompt, for example:

```text
/eval-builder classifier change_risk
```

Keep in mind that classifier evals count toward your usage, the same as code review evals do. The command is in public beta and requires a Claude subscription, because API keys aren't supported.